Workflows and agents are the two strategies for handling user tasks that Claude can't complete in a single request. In an app built with the Claude API, a workflow runs a series of calls to Claude through steps fixed in advance, while an agent hands Claude a goal and a set of tools and leaves the route to Claude. Both exist for the same reason: some tasks need more than one request and response.